**Q: I keep seeing a "plugin" mentioned with Claude for Nonprofits. What is it, who made it, and do we need to install it ourselves?**

The Claude for Nonprofits plugin is a set of skills and integrations for nonprofit work. Anthropic built it with about 30 nonprofits that belong to its design partner circle. There is no installation step for a verified nonprofit, because the plugin comes pre-installed for every one of them. It contains 14 skills, grouped into four areas: knowing your organization, marketing, your team, and fundraising. A nonprofit starts by giving Claude its organization's context and then uses the ready-made skills.